**Q: My MCP server's `401` includes a `resource_metadata` address. Is serving the document there enough for self-hosted Claude Managed Agents, or does the well-known path matter too?**

Serve it in both places. An MCP server used with workload authorization grants publishes RFC 9728 metadata at the well-known address and at any `resource_metadata` address that its `401` names, with no redirect at either one. Two fields need care. Set `resource` to the URL that agents call. Add the authorization server's exact issuer URL to `authorization_servers`; this is the OAuth server where the deployment trades its signed grants for access tokens, so copy the value precisely as that server states it.